**Q: What breaks going from `claude-fable-5` to `claude-fable-5-1`?**

Three things change on the Claude API with Claude Fable 5.1.

1. Forced tool use fails. A `tool_choice` of `any` or `tool`, which obliges the model to call a tool, returns a 400.
2. Thinking blocks, which carry the model's reasoning, are bound to the model that produced them. The only other models able to read Claude Fable 5.1's blocks are Claude Mythos 5.1, Claude Fable 5.2 and Claude Mythos 5.2. All others drop them.
3. Editing earlier turns invalidates thinking blocks, a behavior called "preserved thinking". Edited history might or might not get a 400.

Audit your code for forced tool calls, model switches within a conversation, and rewrites of past messages.